Before letting contributors use an automated helper to list their notebooks, a repository maintainer named Tomasz wants to know which tools it is permitted to use. In the Claude Cookbooks repository (anthropics/claude-cookbooks), that helper is the `add-registry` command, which adds a notebook to `registry.yaml`. The answer is in the frontmatter, the block of settings between the `---` lines at the top of `.claude/commands/add-registry.md`:

```yaml
---
allowed-tools: Read,Glob,Grep,Edit
description: Add a new notebook to registry.yaml
---
```

The `allowed-tools` line names four tools: Read, Glob, Grep and Edit. The list fits the work the command describes. Claude is told to read the notebook and read `authors.yaml`, and then, once the user has approved the proposed entry, to use the Edit tool to append it to `registry.yaml`.